Agreement with the standard End-User License Agreement (EULA), the pricing and the support terms is the condition for subscribing to a Voyage AI embedding model on AWS Marketplace, and it applies to the user's organization as well as to the user. The Claude Cookbooks embeddings guide gives the order of clicks. Pick the model on the model package listing page, press "Continue to subscribe", read through the "Subscribe to this software" page with care, and, if those terms are acceptable, press "Accept Offer".